**The setup interview in the employment-legal plugin**

The `employment-legal` plugin, part of Anthropic's GitHub repository anthropics/claude-for-legal, handles in-house employment law workflows. Its setup step is a skill named `cold-start-interview`, a set of written instructions for Claude. The skill asks which states and countries have employees, reads seed documents supplied by the user (the company handbook and three termination memos), and produces an escalation table that is aware of jurisdiction. It is intended for three occasions: a fresh install, a CLAUDE.md configuration file that still carries `[PLACEHOLDER]` markers, and a re-run with `--redo` or `--check-integrations`.

The skill states its own reason for existing. Employment law, it says, is "jurisdictional down to the bone," and "The right answer in Texas is the wrong answer in California." The interview therefore maps the footprint, meaning every state and country with employees, so that the escalation table knows which rules apply where.

The work follows a fixed order. Part 0, which covers the user's role and integrations, comes first. The footprint questions follow, covering states and countries, the triggers for hiring and termination review, and severance practice. Claude then reads the handbook and the three memos, builds the jurisdiction-specific escalation table, and writes the configuration file last.

That file is the completed practice profile, and it is written to this path:

```
~/.claude/plugins/config/claude-for-legal/employment-legal/CLAUDE.md
```

Claude is told to create parent directories where they are missing. The section scaffold for the profile comes from the template at `${CLAUDE_PLUGIN_ROOT}/CLAUDE.md`.